Kwame is about to let a publishing company's developers sign in to Claude Code through their browsers. The company's connection uses the `broker` flow, the operating system's Microsoft Entra sign-in, which Claude Code in the terminal can't use. He knows the tenant's sign-in rules look at devices and wants the launch to go smoothly.

Before he turns on **Allow Claude Code to sign in with the browser instead of the Entra broker**, available because he manages Claude Code from the Enterprise Admin Console, two checks come first. If the tenant requires it, he grants consent for the `offline_access` scope. If Conditional Access policies check the device, developers' browsers must be set up to identify it, for example Microsoft Edge signed in with the work account on an Entra-joined Windows device. No browser setup satisfies a policy that requires token protection; a browser can't meet it.